Lena maintains a hand-typed wiki page listing her agency's Claude plugins: what each is called, what it does, who made it and when. The page keeps going stale, and she wants to fill it from live data.

Her agency is on Claude Enterprise, so she can call Get Plugin in the Claude Plugins API, `GET /v1/organizations/plugins/{plugin_id}`. These identifying fields come from an example 200 response:

```json
{
  "id": "plugin_01JyHfbRkZvD1gW7oTqXc3Ne",
  "type": "plugin",
  "name": "code-review-helper",
  "display_name": "Code Review Helper",
  "description": "Reviews pull requests against your team's conventions.",
  "manifest_version": "1.2.0",
  "marketplace_id": "marketplace_01HxQ3v9KpZ2mTn8RwLc4Ys7",
  "owner": {
    "type": "organization"
  },
  "created_by": {
    "email_address": "user@example.com",
    "type": "user_actor",
    "user_id": "user_01WxYzAbCdEfGhJkMnPqRsTu"
  },
  "created_at": "2026-03-14T09:26:53.589793Z",
  "updated_at": "2026-03-14T09:26:53.589793Z"
}
```

Lena maps `display_name` to the heading, `description` to the summary, `created_by.email_address` to the author column, and `created_at` and `updated_at` to the dates. The Plugins API is unavailable to Claude Platform (Claude Console) organizations and to organizations with HIPAA readiness enabled.